Finding that the ID and the alias of Claude Opus 5.6 both read `claude-opus-5-6` is expected. From the 4.6 generation onward there is no dated ID for an alias to point to, because the short name is already a pinned snapshot, just like any other Claude model ID. Resolving to a dated ID is what aliases do on pre-4.6 models only. The newer names, which pin a snapshot on their own, are known as dateless IDs.